**I want to add a tool after a few turns, but the SDK message thread helper rejects my turn. Without threads I could swap tools on any request. What now?**

On a message thread (beta, Messages API; the server briefly stores the conversation), `system` and `tools` are sent only in the create request. Once the thread has a response, the helper refuses any turn that changes either one.

You have two routes. Start a new thread from the existing thread's `params`, or `fork` the thread and `update` the fork before its first turn. Either way, the whole conversation goes out in a new create request.

On models such as Claude Opus 5.6 and Claude Sonnet 5.6, the change invalidates earlier `thinking` and `redacted_thinking` blocks. Only the `params` route lets you leave them out, since a fork keeps them.